**Real-time validation assistance in the Zoom plugin's Form Completion Assistant**

Real-time validation assistance is a feature of the Form Completion Assistant use case in the partner-built Zoom plugin (Anthropic's knowledge-work-plugins repository). A `"blur"` listener is attached to the form in capture mode, with `true` as the third argument. It adds a `valid` or `invalid` class depending on `e.target.validity.valid`, so that the agent in a Zoom Cobrowse SDK session can see the error and give guidance.

```javascript
form.addEventListener("blur", (e) => {
  if (e.target.validity.valid) {
    e.target.classList.add("valid");
  } else {
    e.target.classList.add("invalid");
  }
}, true);
```